To find the Transcript of a message flagged in a Safety Case under Enterprise Frontier Safeguards (beta), follow `transcripts[].object_key` in the case file. Its folder is named by workspace UUID instead of the `wrkspc_` ID, and `default` is used when no workspace is named. Expect gaps: the value is `null` where Anthropic retained no copy, and the object can be missing too. To match the entry with a Messages API response, compare the response's `id` to `item_id`. The sender's profile, when included, is in `user_profile_id`, which may be left out despite your having sent a user profile.